Seven kinds of break are checked against the eval when a multi-agent system moves toward one loop with Anthropic's single-agent-loop-kit: dropped handoff, lost rule, shortcut, wrong pick, unwanted write, lost thread and unhappy path. For each one, the plan names the tasks that would notice it. Writing "none" marks a gap to raise, and a third column holds the gap and the task to add. The kit's `skill/templates/PLAN.md` calls this table the break map.